**GraphQL as a Second Way to Query Zoom**

The Zoom plugin is a Claude plugin for planning, building and debugging Zoom integrations, kept in the `partner-built` directory of the GitHub repository anthropics/knowledge-work-plugins. Among its skills is one called `rest-api`, and among that skill's examples is a short file, `graphql-queries.md`, titled "GraphQL Queries (Zoom)".

The file says when it applies. It is for a forum question that, underneath its wording, is really asking "how do I fetch X without calling 10 REST endpoints". A REST API exposes data through separate endpoints, so a developer who needs several related pieces of data may have to make many calls. GraphQL is a query language in which the client describes the data it wants, which is why it comes up when someone is tired of chaining requests.

The plugin's guidance limits what a developer should expect from it. Zoom GraphQL is to be treated as an alternative query surface, meaning another way of asking for data. The file warns that not all REST resources are available there, so the existence of a Zoom REST resource is no proof that GraphQL can return it.

Authentication does not change with the surface. The guidance states that auth is still OAuth, the protocol by which an app obtains an access token, and it names missing scopes as the most common failure mode. A scope is a permission attached to an OAuth token, so a failing GraphQL request most often traces back to a permission that the token lacks.